**Code review: a Python normalizer in a Claude API proxy**

The proxy under review tidies other teams' requests and responses for Claude Opus 5.6, a model with preserved thinking. On such models, a prefix check can invalidate thinking when the system prompt, tools or messages before it change.

```python
def tidy_request(body):
    moved = [m for m in body["messages"] if m["role"] == "system"]
    body["system"] += "".join(m["content"] for m in moved)
    body["messages"] = [m for m in body["messages"] if m["role"] != "system"]
    return body

def tidy_response(resp):
    resp.pop("input_transformations", None)
    return resp
```

**Hoisting system messages.** `tidy_request` lifts each `role: "system"` message into the top-level `system` field. That move invalidates the thinking already in the conversation. These messages must stay at their original position in `messages`, so the function should be deleted.

**Trimming the response.** `tidy_response` discards `input_transformations`, which belongs to the caller and should be returned. The pull request also proposes filtering out thinking blocks that have no text. Those blocks have to go back as well, because each is complete, with the encrypted reasoning stored in its `signature`.

**Silent retry.** The description says the proxy will catch prefix check 400 errors and retry quietly. Rewrites made by a proxy alter a history that callers may be unable to inspect or repair, so hiding the error is not acceptable. Recovery on the caller's behalf is an option only if the proxy reports it, since the caller's history continues to hold the change.